**Q: I've been copying capability names for my Zoom Layers app out of the official guide, and I noticed both `clearWebview` and `clearWebView` floating around. Which spelling belongs in my config?**

Use `clearWebView`, with a capital V. The partner-built Zoom plugin for Claude flags this as a gotcha in its Zoom Apps SDK Layers API reference: the official guide lists the capability as `clearWebview`, with a lowercase "v", in one config example. The camelCase form `clearWebView` matches the actual method name, so that is the string to place in the `capabilities` array passed to `zoomSdk.config()`. It sits next to its drawing counterpart, `drawWebView`, which is capitalized the same way:

```javascript
'drawWebView', 'clearWebView',
```